`McpServer` is the class that initializes a server in v1 of the MCP (Model Context Protocol) TypeScript SDK, `@modelcontextprotocol/sdk`. Its constructor takes an object with a `name` and a `version`. The Node/TypeScript guide in Anthropic's mcp-builder skill shows the call below; that guide is for projects that already depend on v1, and new servers should use the v2 guide.

```typescript
const server = new McpServer({
  name: "service-mcp-server",
  version: "1.0.0"
});
```